A graduate student has spent a semester studying on-chain lending and expects to collect many saved analyses and charts. He asks whether he can make, reopen, rerun and remove them from within Claude.

The Allium connector for Claude lets users save blockchain results as Explorer queries and add charts, and it lists eight Explorer tools. Five concern queries:

```
create_explorer_query
get_explorer_query
list_explorer_queries
run_explorer_query
delete_explorer_query
```

Three concern visuals:

```
create_explorer_visual
get_explorer_visual
delete_explorer_visual
```

By their names, both groups have create, get and delete operations, while the query group also has one for listing and one for running. For the student, `create_explorer_query` matches saving an analysis, `list_explorer_queries` matches seeing what exists, `run_explorer_query` matches running one again, and the two delete tools match his end-of-term cleanup.